A connector usage range in the Claude API's Get Connector Usage endpoint ends today unless told otherwise, and that default is fixed when the first page is served and kept for the whole pagination sequence. To stop earlier, a Claude Enterprise caller with a `read:analytics` key gives a UTC YYYY-MM-DD date that is itself excluded from the range, is no later than today, and falls within 366 days after `starting_date`. That optional parameter is `ending_date`, which is invalid without `starting_date`.

```
GET /v1/organizations/analytics/connectors?starting_date=2026-04-01&ending_date=2026-04-08
```